Long ago, a data analyst told Claude Code how hard the model should work, and she expected the choice to follow her everywhere. When a newly released model arrived, her old preference seemed to have been ignored.

This was deliberate. Claude Code's `/effort` command picks an effort level, and it had become per-model, meaning that each model keeps its own level. As of Claude Code 2.1.280, an effort level saved before `/effort` became per-model no longer applied to newly released models such as Claude Opus 5.5. Those models start at their default effort until the user picks a level. The analyst's fix was to choose a level for Opus 5.5 herself:

```
/effort
```